# Pre-Launch Checklist: Domain Lists Across the Claude Console and Your Requests

Two layers can limit which sites Claude's web-accessing server tools reach. An organization may configure domain restrictions in the Claude Console, and each Claude API request may add its own through `allowed_domains` or `blocked_domains` on the tool object. The layers apply together. Check these items before shipping a list.

- **Pick one field.** `allowed_domains` and `blocked_domains` cannot both appear in the same request.
- **Stay inside the organization's allowed list.** A request's `allowed_domains` has to be a subset of it. Any entry outside it produces a validation error.
- **Compare against the organization's blocked domains.** If your allowed list contains one, the request fails with a `400` error, and that error names the entries in conflict.
- **Keep `*` out of the domain.** `example.com/*` and `example.com/*/articles` are accepted. `*.example.com` and `ex*.com` are invalid formats and draw a 400 `invalid_request_error` when the request is made.
- **Use ASCII only.** In a homograph attack, a Unicode lookalike slips past a filter: `аmazon.com` written with a Cyrillic `а` cannot be told from `amazon.com` by eye, yet it is another domain. Audit entries you already have, in allow lists and block lists alike.

The last item is easy to automate in Python:

```python
domains = ["example.com", "docs.python.org"]
for entry in domains:
    if not entry.isascii():
        raise ValueError(f"Non-ASCII domain entry: {entry!r}")

tool = {
    "type": "web_search_20250305",
    "name": "web_search",
    "allowed_domains": domains,
}
```